Priya is the only lawyer at a small software company. Last month she set up one legal assistant plugin for contract work, and now she wants to add another for employment questions. She wonders whether she will have to describe her company from scratch a second time.

The Claude for Legal plugins handle this with a shared Company Profile. Its template is the file `references/company-profile-template.md` in Anthropic's claude-for-legal GitHub repository. The rule is stated at the top of the template: "The first plugin you set up writes this; the rest read it." When Priya set up her first plugin, that plugin wrote the profile. The second plugin she installs reads the same profile, because one Company Profile serves all Claude for Legal plugins.